Why can't the Claude API have one storage rule for everything? A developer extending a knitting-pattern assistant asks this while trying to predict how a feature she hasn't used yet will treat her requests.

Storage needs differ between APIs and features, so her first question is whether the feature has to store customer prompts or responses to do its job. If it doesn't, it might be eligible for zero data retention (ZDR). Eligibility is possible rather than automatic, so she confirms it in Anthropic's feature eligibility table.

If the feature cannot work without storage, Anthropic designs for the smallest possible retention footprint. It retains only what is technically necessary for the feature to function, and it purges that data on the shortest practical time to live (TTL), the period after which data is removed. Anthropic also aims to give customers control over the retention length.